Preparing a chart for a California case, a trial lawyer sees that a ready-made list of what must be proven differs from the wording the state's standard jury instruction uses. Which one wins? The list came from the element templates of the claim-chart skill, in the litigation-legal plugin of Anthropic's claude-for-legal repository, and the file answers plainly: "Templates are a baseline, not an authority. The controlling pattern instruction or statute always controls." The pattern jury instruction, CACI in California, or the governing statute therefore prevails. Following the file's directions, the lawyer edits the list before mapping if the instruction adds, drops or rewords an element. The chart's `_elements` sheet then records the template used, the pattern instruction or statute consulted, and any jurisdiction-specific modifications.